Priya runs support for a small team building a scheduling tool, and the same three questions keep landing in her queue. One developer wants to produce meeting addresses on the server, another wants to join a call through code, and a third asks whether a meeting link works inside an embedded player.

The Zoom plugin for Claude, a partner-built plugin in Anthropic's knowledge-work-plugins GitHub repository, groups these together. Its use-case guide "Meeting Links vs Embedding (REST `join_url` vs Meeting SDK)" calls them a high-frequency confusion cluster and lists them as "Generate Zoom Meeting URLs server-side", "Join meeting via API" and "Can I use the `join_url` inside Meeting SDK?"

Priya can send all three developers to that guide. It sorts each request by one decision: send the user to a Zoom client with `join_url`, or embed the meeting with the Meeting SDK.